**Q: Do investment firms end up creating new jobs when they adopt AI? Which ones?**

They do, according to Anthropic's guide "The AI investment firm," which says firms add roles they didn't need before. One example is the embedded AI engineer, who sits with the investment teams and builds agents for the work analysts want to hand off. The guide also points to owner roles: people responsible for the skills that Claude follows, and for the evals that test Claude's work. These are offered as examples of new roles rather than as a complete list.